**We're moving an old SQL database over to MongoDB and I'm worried about modeling the data badly. Is there a piece of the MongoDB (Self-Managed MCP) plugin for Claude aimed at that?**

The `mongodb-schema-design` skill fits your case. In the Claude marketplace listing for MongoDB (Self-Managed MCP), it is described as covering MongoDB schema design patterns and anti-patterns, meaning both approaches to follow and approaches to avoid. The description gives four situations in which to use it: designing data models, reviewing schemas, migrating from SQL, and troubleshooting performance issues caused by schema problems. Your project touches at least two of them, the SQL migration and the data model design.